Sketching his first mod that deals with configuration, a game developer named Oskar lists three things he wants: sometimes watch and do nothing, sometimes swap a value, and sometimes say no.

A `settings.read` hook in a Claude Code mod covers all three, and the return value picks which one happens. `next(e)` calls the next handler in the chain; returning its result unchanged leaves the settings as they are. Returning `{ value }` changes them. Returning `{ deny: reason }` refuses the request.

```javascript
on('settings.read', async ($, e, next) => {
  if (next.origin.plugin === 'noisy-mod') return { deny: 'Not allowed here' }
  return next(e)
})
```

Running on Claude Code's own reads requires v2.1.304 or later. If Oskar uses a Team or Enterprise login or a managed machine, the built-in guard can skip the hook in a mod he installs or loads with `--plugin-dir`.